**Running Claude Tag sessions on a self-hosted runner pool**

To decide where a Slack channel's sessions run, supply the ID of a self-hosted runner pool (`ccpool_`) or of an active environment (`env_`). One field takes either kind. A channel that stores no ID uses the one from the nearest broader level, such as its workspace, and the result is `null` when no level has one. This field is `environment_id`, a setting of the Claude Tag API, which is in beta and restricted to Claude Enterprise organizations.